**Briefing for Pipe17 Admins: The Claude Connector**

**Subject.** The Claude marketplace lists a connector that gives Claude access to Pipe17. The points below, all drawn from that listing, cover what an admin of a Pipe17 organization would want to know about its scope.

**Who Claude acts as.** Each person signs in with their own Pipe17 account. Claude works as that Pipe17 user, and its view is limited to what the user can see. The account reaches every organization that the person belongs to, so the sign-in is not confined to a single organization.

**What Claude reads.** Order-related records include orders, shipments, fulfillments and exceptions. Catalog and stock records include products, inventory and locations. Claude also reads customers, along with the account's integrations, routing rules and automations. The data originates in the systems connected to Pipe17: sales channels, ERPs (enterprise resource planning systems), warehouses and 3PLs (third-party logistics providers).

**What Claude can change.** Reading is only part of the connector's scope. Claude can create sales orders, update orders, cancel orders and record fulfillments. For cancellations, the listing describes a check: Claude first presents a summary of what will change and asks the user to confirm before it proceeds.

**The admin control.** An admin can turn off MCP (Model Context Protocol) access for an organization. The setting applies to an organization, and it is changed in Pipe17.